Enterprise Managed Auth can't auto-connect members to an MCP server that is reached through a Claude Enterprise MCP tunnel, because auto-connect doesn't work through a tunnel. For OAuth, each member signs in to the MCP server individually. Include that step in the rollout plan for a tunneled server, since every member who uses the server has to complete the sign-in.